**Platform Zero Data Retention terms: exemptions for platforms**

The Platform Zero Data Retention terms normally have to be accepted by a platform that offers Claude to its own customers and wants Claude Opus 5.6 under legacy zero data retention (Legacy ZDR). Two exemptions exist. One applies when earlier signed terms cover the model, the other when the account team confirms that the platform has only non-promptable offerings. Neither removes the need for the account team to confirm eligibility.